**After an update, the standard entry for a model vanished from our Claude Desktop model picker. I thought the 1M preference only chose the starting selection?**

That was the earlier behavior: the preference only moved the starting selection, and only for the first model. Claude Desktop v2.31226.0 (2026-10-08) changed `inferenceModels[].prefer1m` and `modelPrefer1mContext` in third-party deployments.

From that release, each model that offered 1M and had the preference showed as one model picker entry, with no standard entry beside it. New sessions on that model used the 1M context window, including for people who had previously picked the standard entry. Sessions that had already started kept the context window they had.